After a move to a new hosting provider, a grocery delivery company's internal usage widget gets 401 Unauthorized on every call to Claude Platform's Compliance API. The developer adds a timer that tries again each minute, hoping the problem clears. It will not clear with waiting, because a 401 points at the key itself. The Compliance API returns it when the key is not recognized, has been deactivated, or has expired. The timer should go, and the widget should stop and alert someone when a 401 arrives. The developer then checks which key value the new environment sends and whether that key is still active. Once the key is re-enabled or replaced, the request can be resent. A key that lacks a scope gives a different status, 403 Forbidden.